**`skills/` and `commands/` in a Claude Code plugin**

`skills/` is the default directory for a Claude Code plugin's skills, and each skill has its own `<name>/SKILL.md`, for example `skills/deploy/SKILL.md`. A plugin loads as a single skill when three conditions all hold: `SKILL.md` is at the plugin root, there is no `skills/` directory, and there is no `skills` key. `commands/` is the default directory for flat Markdown command files, such as `commands/status.md`, but new plugins should prefer `skills/`.